On a Kubernetes cluster at a podcast network, an engineer needs to clear a wrong hostname that was saved on first install, so Claude can reach the episode archive. She plans to clear it now and work out the next command after lunch.

The order should be reversed. On a Helm install of a Claude Enterprise MCP tunnel with a server certificate that the setup component issues, new pods can't start once the stored domain is removed, until setup passes. She prepares the `helm upgrade` command with `--set setup.force=true` first, then removes the stored domain:

```bash
kubectl -n mcp-tunnel patch secret mcp-tunnel -p '{"data":{"tunnel-domain":null}}'
```

Immediately afterwards she runs the prepared command; with Argo CD, a full sync with no `setup.force` replaces it. An install with another name uses that name in place of `mcp-tunnel`. Research preview tunnels need release 3.0.0 or later.